Security investigations and compliance work are the two purposes for which Daylight Security monitors how an organization uses Claude. It does so as an integration on the Claude Compliance API. In Claude Enterprise, the Primary Owner turns that API on from Organization settings > API before an access key is created; on Claude Platform, customers contact their Anthropic sales team.